# Briefing: the final run of the Claude Cookbooks latency optimization notebook

**What it is.** The file `race.jsonl` records the last run behind "Putting it all together", a section of the latency optimization notebook in Claude Cookbooks.

**What ran.** Nine model settings made the shortlist: Haiku 5.5 and Sonnet 5.5 at every effort, and Opus 5.5 with fast mode at every effort. Each was run with prefetch and bigger pages on or off, for 36 settings in all. Over 3 rounds the run made 16,632 task attempts, and every one counts.

**Caching.** Prompt caching was on for each line. The cache for a setting was written before its tasks started, which kept every counted attempt from finding it cold.

**What is ranked.** The notebook ranks 32 settings. It drops Haiku 5.5 at `low` effort, which did not reach the notebook's 95% bar on the baseline loop.

**Slow attempts.** The run itself had no time limit. Measured against the notebook's 60-second `TIME_LIMIT`, 49 attempts went over, and all 49 were on Haiku 5.5 at `high` effort. They stay in the file as they ran. The notebook applies the limit when it reads the file, by passing this argument:

```python
stop=TIME_LIMIT
```

With it, each of those attempts is scored as the notebook's `run_task()` would have left it: stopped at 60 seconds with nothing recorded, and therefore wrong.